A brewery group plans to move Claude's Slack sessions from Anthropic's hosting onto machines it operates. The engineer leading the move asks whether the existing allow and block lists for websites will carry over.

They will only under one condition. Those lists are domain entries in Claude Tag Bundles, managed through the Claude Tag API (beta, Claude Enterprise organizations only), and entries act only on requests that travel through an Agent Proxy. In a self-hosted environment, they take effect only if its sessions send their requests through such a proxy. Otherwise the entries neither allow nor block anything.

The proxy can be one that the brewery runs itself. The Claude Code documentation covers it under Self-hosted Agent Proxy at `https://code.claude.com/docs/en/self-hosted-agent-proxy`. The migration plan should route session traffic through the proxy before anyone relies on the block entries.